**Briefing: testing a designed binder against the target's biology**

Three checks in the binder-gauntlet skill, published in Anthropic's anthropics/life-sciences GitHub repository, look past the designed complex to the setting in which the binder must work.

**Would it block the natural partner? (A5)** Claude superposes the natural partner's complex onto each predicted design complex. It reports two things: steric clash with the partner, and the fraction of the partner's footprint (its contact area on the target) that the design covers. The verdict is written as "predicted blocker: yes/no". Clash is the stronger evidence, and footprint overlap alone counts for less.

**What else might it bind? (A6)** This panel runs when sequences are available or can be staged. Each design is co-folded, meaning predicted together in one complex, with the target's closest human paralogs, same-family domains and 1–2 unrelated same-fold decoys. Low confidence is the desired result for all of these. Mouse and cynomolgus orthologs are treated differently, because cross-reactivity is usually wanted for animal models and is reported as such. The report must say that co-folding confidence separates on-target from off-target only roughly.

**Does the surface exist on the cell? (A9)** A design made against a bare, truncated crystal construct can aim at a surface that is glycan-covered or absent on the cell. To catch this, Claude reviews the target's UniProt entry for N-glycosylation sequons, annotated glycosites, disulfides, natural variants and isoform boundaries near the footprint. Leads are then re-predicted against the full extracellular region or full domain architecture, not only the truncated construct, and the approach direction is checked relative to the membrane and other domains.